`AnthropicGoogleCloud` (the Python and TypeScript name) is the beta SDK client for Claude Models on Google Cloud (Anthropic managed), the Claude API run by Anthropic and reached through your Google Cloud project. It does two jobs for you. First, it resolves your Google credentials. Second, it builds the base URL from three values: your project, your location and your workspace ID.